Terraform needs a login and an organization ID before it can manage Claude Platform resources from your terminal, and a single command-line tool can provide both. That tool is the `ant` CLI, which the beta Anthropic Terraform provider requires together with Terraform 1.11 or later. Running `ant auth login` writes a profile, meaning a named configuration file holding your login, and the provider picks it up unless `ANTHROPIC_API_KEY` or `ANTHROPIC_AUTH_TOKEN` is exported. Running `ant auth status` prints output where the organization ID appears.